`limits.max_event_read_bytes` and `mcp.max_result_bytes` keep large data from permanently ending sessions when self-hosted Claude Managed Agents is upgraded from 0.16.0 or earlier. For a session with hundreds of megabytes of events (10,000 turns take about 140 MB), raise the first past that size and add server memory. Set the second to `102400` to retain the old 100 KiB limit on a stored MCP result, since a larger one can end its session after a rollback. Remove it once you're sure of keeping 0.20.0 and servers have memory for results up to 8 MiB.